The analysis tool made Claude work "more like a real data analyst" on data such as CSV files, according to Anthropic's October 24, 2024 announcement of this Claude.ai feature for running JavaScript. Instead of relying on abstract analysis alone, Claude could systematically process the data: cleaning it, exploring it and analyzing it step by step until it reached the correct result. Anthropic described the tool as building on Claude 3.5 Sonnet.